**Glossary: six terms for developers using Claude on Bedrock's `bedrock-runtime` endpoint**

These entries apply to Claude on Amazon Bedrock's `bedrock-runtime` endpoint, which offers the `InvokeModel` and `Converse` APIs.

**Compaction on demand.** A beta feature that can summarize a conversation on request. It is limited to supported models and is called through InvokeModel, not Converse. InvokeModel takes beta names from the `anthropic_beta` array in the request body, and the name for this one is `compact-2026-09-04`.

**`CountTokens`.** The Amazon Bedrock API that provides token counting for Claude on this endpoint. An AWS SDK makes the call, and only select models are covered.

**Explicit cache breakpoints.** The way to use prompt caching on `bedrock-runtime`. They replace automatic prompt caching, whose top-level `cache_control` field this endpoint doesn't support.

**Invocation logging.** A Bedrock service that records the prompts and completions associated with your usage. Switching it on opens that content to neither AWS nor Anthropic.

**Resumable Messages.** A second beta feature on this endpoint. Like compaction on demand, it is reached through the InvokeModel API.

**User profile ID.** The identifier for the user profiles feature. On `bedrock-runtime` it belongs in the request body and not in a header, and it works only with models that accept a user profile ID.

Three of the six entries carry a model condition: compaction on demand, `CountTokens` and user profiles. Confirm that your chosen Claude model qualifies before you build on any of them. The two beta entries, compaction on demand and Resumable Messages, share the InvokeModel route, which is also the API that Anthropic's SDKs and the `ant` CLI call on this endpoint.